**Questions and answers: Get Cost By Dimension in the Claude API**

*Which request retrieves an organization's cost breakdown?*

The operation is named "Get Cost By Dimension" and is part of the Claude API's beta organization analytics. Its method is GET and its path is `/v1/organizations/analytics/cost`.

*What does the operation return?*

It returns cost over a range of dates, with the cost broken out by dimension. A dimension is an attribute along which the cost is split into rows.

*Which currency is the cost given in?*

The endpoint reports cost in USD.

*Where do a row's dimension values appear?*

They appear in the `BetaAnalyticsCostGroup` object. For a single cost row, this object carries the values of the dimensions that the row is broken out by, and `cost_type` and `token_type` are among them.

*What values can the order-by type take?*

`BetaAnalyticsCostOrderBy` accepts one of three strings:

- `"amount"`
- `"list_amount"`
- `"time"`

*Are `"amount"` and `"list_amount"` the same value?*

No. They are listed as two separate values of `BetaAnalyticsCostOrderBy`, alongside `"time"` as the third.

*Can `token_type` be used as a `BetaAnalyticsCostOrderBy` value?*

It cannot, because it is not one of the three strings. `token_type` belongs with `cost_type` among the dimension values in `BetaAnalyticsCostGroup`.

*Is the endpoint in beta?*

Yes. It sits in the beta portion of the Claude API reference, and its type names, such as `BetaAnalyticsCostGroup` and `BetaAnalyticsCostOrderBy`, begin with `Beta`.